A two-person team building a contract review app has customers who want it delivered through different clouds. The app reads PDF agreements, streams its answers, cites the clauses it relies on and caches a long instruction prompt. The team fears it must cut features to stay portable.

None of those four needs cutting. Claude is offered on five platforms: the first-party Claude API, Claude Platform on AWS, Amazon Bedrock, Google Cloud Vertex AI and Microsoft Foundry. These features are generally available (GA) on all five:

- Messages, streaming and tool use
- PDF input, citations and search results content blocks
- Adaptive thinking / effort, and extended thinking
- Prompt caching (5m and 1h), token counting and 1M context windows
- The client-implemented bash, text editor and memory tools
- Async tools, for custom tools only

One model-level caution applies: token counting is unconfirmed for Claude Fable 5.2 and Claude Mythos 5.2 on Bedrock.